Dana's school adopted OpenSciEd, and she has its lessons on her shelf. She wants an extra day on the same standard and fears getting back a reworded copy of what she already teaches.

The `k12-lesson-plan-creation` skill in Anthropic's anthropics/k12-teacher-skills repository rules that out. When the conversation shows signals of OpenSciEd (OSE), the teacher is "OSE-confirmed". Because she already has the curriculum, Claude is told to write a distinct lesson that complements it, and not to replicate or lightly adapt any OpenSciEd lesson. Claude consults the OpenSciEd materials in the Learning Commons Knowledge Graph (Science call 2 in `learning-commons-kg.md`) to understand which phenomenon, practices and routines OpenSciEd uses for the standard. It then designs an original investigation and discussion sequence that covers the same three-dimensional learning differently.